# From goldfish to colleague: memory in Claude Managed Agents

An agent on Claude Managed Agents works inside sessions, and a session on its own is an isolated context in which nothing persists. The Code with Claude 2026 workshop "Agents that remember" takes this as the "cheap, live" end of a spectrum. Next along it is the memory store, a persistent filesystem that the agent reads and writes across sessions. At the "batch, distilled" end is Dreaming, which reads transcripts and writes a new store to give consolidated recall.

The two memory primitives answer different needs. In the workshop's advice, a memory store fits when state has to carry across sessions right now. Dreaming fits when the store should be reorganized to become more effective, or when there are additional transcripts for the agent to remember from.

The exercise illustrates the second case. A dream, run with `claude-opus-4-7` in the workshop's CLI example, takes in the existing store, three seeded historical sessions and two recent ones. A new session is then created on the output store. The workshop's talking point is that the agent now recalls facts from sessions it never took part in, because Dreaming consolidated the historical transcripts into the store it reads. The workshop labels this "Goldfish → colleague."

Participants are asked to check how the files were reorganized compared with the live store. Two experiments are suggested. One is to rerun the dream with different `--instructions`, the optional steering prompt that shapes how a dream organizes what it extracts. The other is to create more sessions with the memory store attached, dream over them, and observe how the memory is modified.